Every file check has passed for the Claude Code slash command that Omar, a university research programmer, wrote for his lab. He still hasn't seen it run, and he wonders what to look for when he tries it.

That step is Level 3, manual command invocation, in `testing-strategies.md`, a reference of the command-development skill in the plugin-dev plugin (Anthropic's claude-plugins-official repository). It comes after two levels that inspect the file's structure and its frontmatter fields, and it tests three things in a live session: the command appears in `/help`, it executes without errors, and its output is as expected.

Omar starts Claude Code with `claude --debug`, types `/help` and finds his command in the list. He then invokes it and compares what comes back with what he intended, and he looks through the debug logs for errors or warnings.